Artboard names, component names and notes in a Claude Design prototype are all readable by Claude Code, so they deserve attention before a build begins. Give each artboard (a single screen on the canvas) and each component a clear name. Record decisions as you make them in a note on the artboard, for example the reason you picked tabs over a sidebar, so Claude Code has that reasoning during implementation.